**Past months in project reports**

"Past months" is one of the cautions attached to Usage and Cost Analytics API reports by project and project tag (beta, for Claude Enterprise organizations with access to project tags). The total for a claude.ai project or a tag value in an earlier month can change later, even if the month's rows add up, and there is no fixed date after which it becomes final. Save every month's report, then request the same month again later and compare the rows.